Blank release notes in every list response, rejected uploads, and a rollback that will not go through can all appear at once in a Claude Enterprise organization. If the failed Plugins API requests carry `cmek_key_network_blocked` or `cmek_key_disabled` with status `400`, the organization's own encryption key is unavailable, and that key encrypts version files plus five version fields. One action resolves the errors and the `null` fields together: restoring the customer-managed encryption key.